`mime_type` and `size_bytes` in the Claude Compliance API's chat file metadata both describe the file's preferred downloadable variant:

```
mime_type: string or null
size_bytes: number or null
```

`mime_type` gives that variant's MIME type, for example 'application/pdf', and may be null for files with no downloadable content, such as code-interpreter outputs. `size_bytes` gives the variant's size in bytes, if the size is known.